At the end of a build script, Diego has one line that kicks off a scheduled task using a Claude Console key. The script runs in an Anthropic-hosted Claude Code cloud session with **Limited** network access. His Console organization is already on the **Trusted organizations for sandboxes** list, the **Capabilities** page list that allows keys from named organizations. His Messages requests go through, yet that last line still fails.

This is expected. Starting the week of December 14, 2026, sessions with **None** or **Limited** access block some Claude API calls made with another organization's credential, and scheduled task triggers are among them. Unlike his Messages requests, scheduled task triggers stay blocked even for listed organizations. Diego has to send the trigger from outside the session, for example from his own machine, from CI, or from his servers.